`enableWeakerNestedSandbox`, `enableWeakerNetworkIsolation`, `allowAppleEvents`, `allowNestedUserNamespaces`, `network.allowAllUnixSockets` and `network.allowLocalBinding` are keys under `sandbox` that could weaken Claude Code's shell-command sandbox if an engineer turned them on. Setting each to `false` in administrator-deployed managed settings prevents that. Most other loosening settings have no managed-only lock. Engineers can still change `sandbox.excludedCommands`, which runs commands outside the sandbox, and `sandbox.filesystem.allowWrite`, which lets sandboxed commands write to more paths.

```json
{
  "sandbox": {
    "enableWeakerNestedSandbox": false,
    "enableWeakerNetworkIsolation": false,
    "allowAppleEvents": false,
    "allowNestedUserNamespaces": false,
    "network": {
      "allowAllUnixSockets": false,
      "allowLocalBinding": false
    }
  }
}
```